**System prompts and offering classification on Claude Platform**

A system prompt that your product adds does not, on its own, make an offering non-promptable. Non-promptable means that the offering reliably limits the instructions to Claude, the output from Claude, or both. If your own customers (end customers) can type their own requests, the instructions remain open-ended even with a system prompt present. To be classified as non-promptable, the product needs guardrails that enforce the limits. The distinction affects which end customers you can serve with Enterprise Frontier Safeguards (EFS) or, on certain models, zero data retention (ZDR).